**"You must call a tool, but you can pick which one"**

A Claude API request can make tool use mandatory without dictating the tool. Claude then chooses among the definitions in the `tools` list, but it cannot skip them. The setting is `tool_choice={"type": "any"}` in Python. It sits between `auto`, where Claude may use no tool, and `tool`, where one named tool is required. Because it forces a call, it shares the model limits of `tool`: requests succeed on Claude Haiku 5.5 and come back as 400 errors from Claude Opus 5.5, Claude Sonnet 5.5 and Claude Fable 5.1.